**Can a Compliance Access Key fetch the actual files of a plugin version, or just metadata?**

It can download the files. With the `read:compliance_org_data` scope, and while the Compliance API is on, the key can make four groups of read calls in the Admin API's Plugins API:

- **Plugins:** list them, or retrieve one.
- **Versions:** list a plugin's versions, retrieve one version, and download that version's files.
- **Installation and sharing:** list a plugin's installation settings, and list its shares.
- **Marketplaces:** list plugin marketplaces, or retrieve one.

All of these are reads. Be aware that downloading a plugin's files from a member's personal marketplace is the one read that the Activity Feed can record, as `claude_plugin_archive_accessed`.